Yesterday the admin of a wedding-planning assistant closed the **Connect storage** dialog box and went home. Today the venue chain says that its Google Cloud setup just finished, yet the bucket can't be picked for the chain's workspace.

This is expected with Enterprise Frontier Safeguards (EFS) on Claude Platform. A customer's bucket can't be selected for a workspace until its test passes in the Claude Console. The admin proceeds in this order:

1. Wait 10 minutes after the chain's confirmation, because the grants on Google Cloud Storage need that time to take effect.
2. Click **Finish setup** beside the bucket, since the dialog box was closed.
3. Click **Test setup**.

With the dialog box still open, step 2 drops out. For an Amazon S3 bucket, the 10-minute wait isn't part of the steps, and the test follows the customer's confirmation.